Three administrators share responsibility for Claude Code budgets at a biotech startup, and they track changes in a spreadsheet that nobody updates. When the data team's monthly ceiling turns out to have doubled in spring, no one remembers doing it.

The Claude apps gateway already records this. Its `admin_audit` table holds the spend-limit mutation trail, and the admin API's `/audit` endpoint returns it newest-first, showing who changed which cap, with before and after snapshots. Pages hold 100 events by default, and passing the last event's numeric `id` as `after_id` fetches the next page.

The trail is kept for the number of days in `admin.audit_retention_days`, which defaults to 365, and an hourly sweep enforces that window. Under the default, a change from last spring is still there, while one from two years ago is gone.